**Q: I forked an open plugin project and added features. A colleague told me that forks are banned from the Claude plugin directory. True?**

Your colleague is mistaken: forks are allowed. The condition is that the forked plugin needs a name of its own, so change `name` in the manifest, `.claude-plugin/plugin.json`, before you submit through the developer portal on claude.ai.

If you keep the original name, the plugin is held for a reviewer with the finding **Fork uses the upstream project’s name**. A hold lets you submit, but an Anthropic reviewer reads the version before it can go live, and the scan can raise the hold again on each new version. The new name must also differ from any that another organization's plugin uses, which would block submission with **Name is taken**.